**Comparing the two skills in the Gleap plugin for Claude**

The Gleap plugin for Claude ships two skills, `triage-inbox` and `draft-support-reply`, alongside a Gleap connector that connects to mcp.gleap.ai. Each skill handles one support task, and the plugin's marketplace listing describes them as follows.

| | `triage-inbox` | `draft-support-reply` |
|---|---|---|
| Scope | The Gleap support inbox | A Gleap support ticket |
| Work done | Finds what needs attention now and groups it by theme | Drafts a reply to the ticket |
| Result | A proposed assignment and priority for each ticket | A draft grounded in the help center and the customer's history |
| Requests it is meant for | Triaging or reviewing the queue, among others | Answering, replying to or responding to a ticket, or writing a customer response |

Scope is the clearest difference between them. Triage, meaning the sorting of tickets by what needs attention, is applied by `triage-inbox` across the inbox, with a proposal made for each ticket. By contrast, `draft-support-reply` works on the response to a particular ticket.

The two skills also answer different questions. With `triage-inbox`, the questions are which tickets are pressing now, which themes they fall under, how each should be assigned and what priority each should carry. With `draft-support-reply`, the question is what to say to the customer, and the draft draws on help center content and on that customer's history.

Both outputs are described in provisional terms: one skill proposes an assignment and priority, and the other drafts a reply.